**Q: Our self-hosted runner starts Claude Code with `--trust-workspace false` on a partial clone, and git reads can't fetch missing objects. Is there a git version requirement?**

There is: git 2.29 or later. Claude Code 2.1.359 (January 5, 2027) changed git reads in self-hosted runner sessions that lack workspace trust, which includes sessions run with `--trust-workspace false`. In those sessions, downloading the objects that a partial clone is missing requires git 2.29 or newer. A partial clone is a checkout that doesn't hold every object locally. Check the git version installed on the runner and upgrade it if it is older than 2.29.